**Choosing a Claude API tool for builds, scripts, data and setup**

A developer may need Claude to build a project and run its tests, or to automate file management with scripts. Another may want datasets managed and analysis scripts run over files, or packages installed and an environment configured. These jobs fall under development workflows, system automation, data processing and environment setup, and all of them come down to shell commands. The Claude API feature that fits is the bash tool, `bash_20250124`, a client tool whose commands are executed by the developer's own application in a session it keeps alive.